"Can we go ahead and make the storage now?" A customer might ask this of a company that serves it through Claude Models on Google Cloud (Anthropic managed) or Claude Platform on AWS. The answer is to wait, because the company first has to get instructions from its Anthropic account team. This order, steps first and customer-side creation afterward, governs Enterprise Frontier Safeguards (EFS) setups on both platforms whenever a customer will use its own bucket and key.